**"Use style" and starring: two older Claude controls**

The "Use style" menu in Claude, where a selected style used to be chosen, has been deprecated, and Skills now do that job. The project page has changed too. An earlier version let users star a project for quicker access, while on the current page a project is pinned instead. Older tutorials that mention a "selected style" or starring a project reflect the earlier interface.